You do not have to write the agentic loop yourself when an agent uses Anthropic's beta browser or computer toolset, because the SDK offers a component that can run it. That component is the tool runner. The method name depends on the language: call `client.beta.messages.tool_runner(...)` in the Python SDK and `client.beta.messages.toolRunner({...})` in the TypeScript SDK. Here is the Python form, where `browser` holds the driver that controls the browser:

```python
from anthropic import Anthropic

client = Anthropic()
runner = client.beta.messages.tool_runner(
    model="claude-opus-5-6",
    max_tokens=1024,
    tools=[browser],
    messages=[{"role": "user", "content": "Read example.com and summarize it."}],
)
for message in runner:
    print(message)
```